**For an MCP server with both read tools and write tools, do I put `auto` in the default and call it done?**

Do the reverse. In Claude Managed Agents (beta), put `always_ask` in the MCP toolset's `default_config` and set `auto` tool by tool in its `configs`. Tools that only read data get `auto`, meaning the server evaluates each call. Tools that change data also get `auto`, except where you cannot undo their changes outside the sandbox; those get `always_ask`. The strict default matters for any tool that has no policy of its own. If the MCP server adds a tool later, its calls wait for approval. The field names are `defaultConfig` in Java and PHP, and `DefaultConfig` and `Configs` in C# and Go.